Once a batch of annotations is on the page, the user gets a chance to change it: Claude is instructed to present a screenshot of the result and invite edits. The cycle then starts over on the document's following section. When the work is done, Claude is to point out that the viewer toolbar lets the user download the annotated PDF. The PDF Viewer plugin's `/pdf-viewer:annotate` command names these steps Review, Iterate and Finish.